The Quran.ai plugin, listed in the Claude marketplace, makes two claims about how it documents its responses to questions about the Quran. Its listing says that it cites every source, and that it links the ayahs it references. An ayah is a verse of the Quran, so by this description a verse mentioned in a response comes with a link.